Matthew Mazzanti, Software Engineering Manager at Carta Healthcare, said in Anthropic's April 8, 2026 article: "The hardest problems we solved weren't about building a perfect prompt, they were about context construction." For his team, which builds the Lighthouse clinical data abstraction platform, context construction meant the pipeline that assembles the right documentation, the right timeframe and the right priority order at runtime. Mazzanti added: "A perfectly written prompt with bad context gives bad answers. A straightforward prompt with the right context delivers the results you need."